Model retirement can break a cron-scheduled deployment in Claude Managed Agents (beta) from three places: the deployment's agent version, that version's advisor, or an agent it lists. A retired model in any of them makes the next scheduled trigger fail and leaves the deployment paused. The failed run's type does not name the model problem; it appears as `unknown_error`. The exception is Claude Platform on AWS, where no pause happens and each trigger logs `session_creation_rejected_error`.